**Preflight checklist: before your first organization webhook request**

Work through these checks before calling the Admin API under `/v1/organizations/webhooks`, where you manage the URLs that receive Anthropic's events about your organization. The feature is a Claude API beta with the beta header `webhooks-2026-10-07`.

**1. Confirm that the organization has the feature.** Read down the table and stop at the first row that describes you.

| Organization | Result |
| --- | --- |
| HIPAA readiness enabled | Organization webhooks are unavailable |
| Able to use customer-managed encryption keys | Organization webhooks are included |
| Anything else, including customer-owned storage only | Request access from the Anthropic account team |

Because order matters, an organization that fits both of the first two rows can't use the feature. Where the feature is off, expect `404`.

**2. Pick an accepted credential.** The choices are an Admin API key, an access token carrying the `org:admin` scope, or a personal or service account key scoped to the organization.

**3. If it is a token, check its workspace.** An `org:admin` token scoped to any workspace except the organization's default workspace is shut out of all endpoint management requests.

**4. Check the organization role behind the credential.** Skip this step for an Admin API key, which can make every management request. For other `org:admin` tokens, personal keys and service account keys, the account's role sets the limit:

- Listing endpoints or getting one works with `developer` or `admin`.
- Creating, updating or deleting an endpoint takes `admin`.
- Replacing a signing secret takes `admin` as well.

A script that only reports which endpoints exist can therefore run on a `developer` account's key, while one that provisions endpoints cannot.